### Getting Claude Code through a corporate proxy or an LLM gateway

A required corporate proxy that hasn't been configured is a common reason for Claude Code's `Unable to connect to API` errors. The fix is to define `HTTPS_PROXY` first and start Claude Code afterward. Routing model traffic through an LLM gateway or relay is a separate situation with its own setting. There, Claude Code needs the address of the gateway or relay, and you supply it as the value of `ANTHROPIC_BASE_URL`.